`BetaLimitedNetworkParams` is the Anthropic Rust SDK type that configures limited networking for a Claude Managed Agents (beta) cloud environment. A value starts from `BetaLimitedNetworkParams::new()`, and its `.allowed_hosts([...])` method lists the hosts that the agent needs. The value then goes to the `.networking(...)` method of `BetaCloudConfigParams`.

```rust
let network = BetaLimitedNetworkParams::new(); // list the hosts the agent needs in .allowed_hosts([...])
let params = EnvironmentCreateParams::new("my-dev-env")
    .config(BetaCloudConfigParams::new().networking(network));
```